**`continue`, `suppressOutput` and `systemMessage`**

These three fields make up the standard JSON output for all Claude Code hooks, according to the hook-development skill in Anthropic's plugin-dev toolkit.

```json
{
  "continue": true,
  "suppressOutput": false,
  "systemMessage": "Message for Claude"
}
```

`continue` halts processing if it is false, and its default is true. `suppressOutput` hides the output from the transcript, and its default is false. `systemMessage` holds a message that is shown to Claude.